**I've changed the audience, then the repo name, and my GitHub Actions workflow gets an identical 401 from Anthropic each time. Where is the real reason?**

Look in the Claude Console. When a Workload Identity Federation (WIF) exchange is denied, meaning Anthropic refuses to trade your workflow's identity token for a Claude API access token, the response is opaque: a `401` `authentication_error` with the fixed message `Authentication failed`, whichever check failed. Comparing error text between attempts tells you nothing about progress.

Open the authentication history page at `platform.claude.com/keys/workload-identity?tab=history` and find the entry for your attempt. In most cases it shows the deny reason, for example `match_subject_prefix` when the token's `sub` claim doesn't match the federation rule. Not every entry is guaranteed to carry a reason.